**I just joined a team that plans everything in Shortcut, and a colleague mentioned a Claude plugin for it. What kinds of work does it actually cover?**

The Claude marketplace listing for the Shortcut plugin names five kinds of work. Claude can create stories and update existing ones, write docs and edit them, plan iterations, track progress toward objectives, and search across your workspace. The listing gives the purpose as keeping "planning and documentation in step with the work your team is shipping." By that description the plugin covers both reading and writing, since searching and progress tracking sit alongside creating and editing.